**How long should I keep hunting in my harness for a preserved-thinking 400 before I conclude it isn't my fault?**

Stop once three things are true for the pair of requests involved: the diff shows no change in what you sent, the digests match, and the diagnosis carries no pattern.

Preserved thinking on the Claude API checks that the conversation before a replayed `thinking` block is unchanged, and the diagnosis header normally names a pattern, such as `reserialized`, describing the edit. When nothing you sent differs and the API still drops a thinking block or returns a 400, it is not a harness bug. Report the request id to Anthropic.